**RBAC field renames by Admin API endpoint**

RBAC groups, group members and roles in the Claude Admin API each have one renamed response field in API version `2026-10-21`, and the old name is no longer returned.

| Object | Operations | Old | New |
| --- | --- | --- | --- |
| Group | create, list, retrieve, update | `roles` | `role_ids` |
| Group member | list, add, response to removal | `group_id` | `rbac_group_id` |
| Role | list, retrieve | `name` | `display_name` |

Code that parses any of these responses has to read the names in the last column.